The full steps for disabling a community skill are not spelled out in the `disable` skill of legal-builder-hub, a plugin in Anthropic's claude-for-legal repository on GitHub. That skill hands the job to a `disable` workflow kept elsewhere, applies it to the named skill, and tells Claude to load the skill holding it ahead of any substantive work. The place where that workflow lives, together with the detailed uninstall and re-enable workflows, is the `skill-manager` reference skill.